**New to Inference hooks here. How does my server know which person sent a prompt?**

Look at `actor` in the prompt frame, the JSON body that Inference hooks (Claude Enterprise only) sends before inference starts. It describes the principal the request is attributed to and is discriminated on `type`, with the value `"user"`:

```json
{
  "type": "user",
  "id": "user_01AbCdEfGhIjKlMnOpQrStUv",
  "email_address": "alice@example.com",
  "groups": [{ "name": "Finance" }]
}
```

The `id` is a tagged identifier that stays stable across requests for the same account, which makes it suitable for recognizing a returning user. Each of `id`, `email_address`, and `groups` can be null, so handle missing values for all three.